**Q: My prompt is around 700 tokens. I remember needing at least 1,024 for prompt caching. Still too short on Claude Sonnet 5.6?**

It's long enough now. The smallest prompt that Claude Sonnet 5.6 can cache is 512 tokens, and 700 clears that. The 1,024-token minimum you remember applies to Claude Sonnet 5, Claude Sonnet 4.6, Claude Sonnet 4.5 and Claude Sonnet 4. Claude Haiku 4.5 has a higher threshold of 4,096 tokens. After migrating from any of these models, look again at prompts that were too short for caching, because those with 512 tokens or more qualify on Claude Sonnet 5.6.